A seventh-grade teacher hands Claude a lesson on melting ice and asks for three ability levels, saying nothing about particular students. She wonders what the top of her plan will tell her at a glance.

The science reference file of Anthropic's `k12-lesson-differentiation` skill, in the GitHub repository anthropics/k12-teacher-skills, gives a template for the integrated teacher lesson plan. Its header carries the Performance Expectation (PE, the science standard) verbatim, the grade, the duration in minutes, and the anchoring phenomenon in one sentence. A learner-needs line follows. Because she named no specific needs, it reads "UDL defaults applied — CER sentence supports and vocabulary support across all tiers." UDL stands for Universal Design for Learning, and CER for Claim, Evidence, Reasoning. Had she specified learner needs, the line would describe those instead.